Forced tool use is the name for requests in which `tool_choice` has type `any` or type `tool`, so that Claude is made to call a tool. Claude Fable 5.2 (`claude-fable-5-2`) doesn't accept it: a request with either type returns a 400 error. The restriction covers both types, so swapping `tool` for `any`, or the reverse, is not a fix. Anthropic's Thinking and tool choice documentation is the place to read more.